Whenever a greenhouse grower's watering-log agent loses its connection to an MCP server, the developer signs in again by hand and pastes in a new access token. He is about to write a scheduled job to do the pasting.

Claude Managed Agents makes that job unnecessary if the server issues refresh tokens. The agent's token is stored as an `mcp_oauth` credential in a vault, the credential store that Anthropic manages. His credential has no `refresh` block, so it works until the stored access token expires, and then the agent loses access.

Adding `refresh` inside `auth`, with `refresh_token`, `client_id`, `token_endpoint` and `token_endpoint_auth`, changes the outcome. Anthropic then renews the token before it expires by posting a `refresh_token` grant to `token_endpoint`.

Leaving the block out is still valid when only an access token with no refresh capability exists, as long as the eventual cutoff is acceptable.